# Review Checklist for a Codebase Concept-Map Playground

This checklist compares a finished playground with the concept-map template of the playground skill, part of the Playground plugin in Anthropic's repository anthropics/claude-plugins-official. A playground is a single HTML file with an interactive visual and a prompt that the user copies into Claude. In a concept map, nodes stand for concepts and edges for relationships.

**Screen arrangement**
- The top area is a canvas with draggable nodes, edges and hover tooltips.
- Under it, a sidebar offers knowledge levels, connection types, the node list and actions.
- A prompt output panel with a Copy button shares the lower area.

**Starting data, for a codebase or domain**
- Between 15 and 20 key concepts appear as nodes, with real file paths and short descriptions.
- Between 20 and 30 edges are already drawn, based on the actual architecture.
- All knowledge levels begin at "Fuzzy", leaving the user to adjust them.
- A "Zoom out" preset hides internal nodes and leaves the top-level ones visible.
- A "Focus on [layer]" preset highlights the nodes in a single area.

**Rendering**
- The map uses a `<canvas>` element with manual draw calls.
- On mousedown and mousemove, hit testing checks the mouse position against the nodes' bounding circles.
- A drag records the offset at mousedown on a node and moves the node on mousemove.
- Drawing clears the canvas and paints edges before nodes, so that edges lie beneath them:

```javascript
function draw() {
  ctx.clearRect(0, 0, W, H);
  edges.forEach(e => drawEdge(e));  // edges first, under nodes
  nodes.forEach(n => drawNode(n));  // nodes on top
}
```